How many production days are stored can be read from the bottom of the morning dashboard in Anthropic's Claude for Manufacturing plugin. The count is printed from the `query` and, like the page's other numbers, is included in the figures block. It fills the `<N>` slot in this line:

```
Generated by morning-plant-pulse — Manufacturing · <N> production days stored
```

That line is the footer of the morning-plant-pulse skill's Operations Command Center.